When a Sana skill turns Workday data into something visual in Claude, such as a chart, a card, or a snapshot page, the output is meant to follow one shared look-and-feel. The Sana from Workday plugin keeps that styling in a dedicated skill, to be loaded every time such an artifact is produced. That skill is called `using-workday-design`.